`sessions.create()` marks the point in Claude Managed Agents where credentials bind. It belongs to session setup, the last of the four onboarding steps, a session being one run of the agent.

```
sessions.create()
```

Since binding happens here, the agent config and environment config can be designed with no credential in hand. Each credential is flagged when the design makes it relevant, collected once at session setup, and then exercised by a smoke test.